**Role rule for the first kept message**

The first kept message, the one right after a compaction block in the Claude API's beta compaction (`compact-2026-09-04`), has two constraints if kept thinking is to stay valid on a preserved-thinking model like `claude-opus-5-5`. Its role must differ from the role of the last summarized message. It also can't be a mid-conversation `role: "system"` message. When either constraint is missed, the API merges it into the last summarized message. Compacting precisely the `messages` of an already-sent request is one way to comply, since Claude's reply to that request then opens the kept turns.